**`BetaExternalKey` scope and immutability**

`BetaExternalKey` is the CMEK external key config object in the Claude API (beta). Configs are scoped to the organization, and Workspaces attach to a config. As soon as any workspace references a config, its provider fields become effectively immutable. The reason is decryption: data that has already been encrypted needs the config in order to be decrypted.